**Q: I installed Claude's desktop app a good while ago. That copy should be fine for trying out my MCP server, shouldn't it?**

Update it first. Before testing a Model Context Protocol (MCP) server with Claude for Desktop, make sure an existing installation is on the latest version. Anyone who doesn't have the app yet can install the latest version from https://claude.ai/download. In this setup Claude for Desktop acts as the MCP host, the application that your server is connected to. With the app up to date, the next step is to configure it for the servers you want to use, by adding them to its `claude_desktop_config.json` file.